**Q: The `external_storage` call succeeded for my customer's bucket. Where do I find the thing they're supposed to run, and can I look it over first?**

Get it from the Claude Console. Even when you register a customer's Enterprise Frontier Safeguards (EFS) bucket with the Admin API (`POST /v1/organizations/external_storage`), the files that the customer runs come from the Console.

For Amazon S3, that means the setup file and its commands, and you can review the file first by reading the Amazon S3 setup files. For Google Cloud Storage, it means the Terraform file and commands. Hand these to your customer, who runs them and then confirms to you that the setup ran.